**Viewer, Editor and Owner roles on a project with an EFS bucket**

The Viewer role on a Google Cloud project lets a person download the objects in all of that project's buckets. This includes a customer-owned bucket for Enterprise Frontier Safeguards (EFS, beta on Claude Platform) and any Transcripts and Safety Case files in it. Those files aren't sealed, so whoever downloads them can read them. The Editor and Owner roles go further, because their holders can also change or delete the objects. Use one project for more than one Anthropic organization only if you accept that access.